A `role: "system"` message sent in mid-conversation through the Claude API has two permitted positions with respect to what comes after it. It can be the last entry in the `messages` array, or the next entry can be an `assistant` turn. A user message directly after it fits neither case. The message carries an operator instruction, must itself follow a user message or an assistant message ending in server-tool use, and is accepted only on supporting models and platforms. Claude Sonnet 5 does not accept it.